Two common wishes when Claude reads webpages through the Messages API are answers that cite the fetched material and a ceiling on how much of that material enters context. For citations, add `"citations": {"enabled": true}` to the web fetch tool definition. For the ceiling, give a token count such as `100000`, beyond which the tool truncates text content; the parameter is `max_content_tokens`. That ceiling is approximate and does not apply to binary content like PDFs. On Managed Agents, only the token limit is available, since its web fetch entry has no `citations` option.